**How to prepare for the log-leave intake questions**

The log-leave skill, in the employment-legal plugin of Anthropic's claude-for-legal repository, records an employee's leave so that deadlines can be tracked. Knowing what Claude will ask makes it easier to gather the answers beforehand.

First, run the command `/employment-legal:log-leave`. Nothing else is required on the line, though a description of the leave (who, what type, which jurisdiction, what start date) may follow it.

Second, expect Claude to read the plugin's configuration before it asks anything. The skill directs it to two parts of `~/.claude/plugins/config/claude-for-legal/employment-legal/CLAUDE.md`: the jurisdiction table and the Systems section.

Third, answer the questions, which arrive together. The skill's instruction is to ask them all in a single prompt and "not drip them one at a time." The list is:

- the employee's name or role, and an anonymized one is fine
- the state where the employee works, which determines which rules apply
- the leave type
- the leave start date
- whether the leave is intermittent
- the expected return date, left blank if unknown
- whether the designation notice has been sent, and when
- whether medical certification has been requested, and when

For leave type, the prompt offers four choices: FMLA, state leave (with the state named), USERRA and ADA accommodation.

Once the state and the leave type are known, Claude returns to the jurisdiction table in the same `CLAUDE.md` file and looks up the entitlement that applies to that type of leave in that jurisdiction, expressed in hours or weeks.